A developer of a school-timetable planner tells the agent in a message to "open /data.csv", because that is the location she gave when attaching the file. The file is not at that path in the sandbox.

The cause lies in how Claude Managed Agents (beta) interprets `mount_path`, the field of a file resource that chooses where an uploaded file is mounted. The value is rooted under the session's uploads directory, not the top of the filesystem. Her Python resource entry was:

```python
{"type": "file", "file_id": file.id, "mount_path": "/data.csv"}
```

With it, the agent reads the file at `/mnt/session/uploads/data.csv`. The entry is correct as written, since paths should be absolute and begin with `/`. The fix belongs in her message, which should give the full sandbox path with the `/mnt/session/uploads` prefix.